# How to respond to an MCP connector's status in the Claude directory

These steps are for a developer who has an MCP connector submission in the Claude directory's developer portal.

1. **Find the status card.** Open the connector from the portal's list of submissions. The card at the top of the page states the status in one sentence and gives a next step when one exists. It shows one of Draft, In review, Changes requested, Not approved, Approved or Published, and your submission won't necessarily go through each of them.

2. **For Draft, look for a note.** Nothing has been sent to Anthropic, and you act next. A draft that was sent back and saved again can carry a note from Anthropic.

3. **For In review, watch the primary contact's inbox.** Anthropic is checking the listing. A reviewer who needs something emails the submission's primary contact.

4. **For Changes requested, select View feedback.** Read the note Anthropic left, address it, and resubmit.

5. **For Not approved, also select View feedback.** Anthropic's notes give the reason. You can still edit the listing and resubmit it.

6. **For Approved, select Publish.** Editing the listing before you publish sends it back to draft for another review.

7. **For Published, nobody needs to act.** The connector is live in the directory. After you submit an edit, the card tells you whether that edit is in review, and the live listing remains until the edit is approved.